A data model refactor that reaches into dozens of files can leave subtle issues that pass initial review and cause production problems later. Four things have to stay consistent across such a change: each reference to the model, the type definitions, the database migrations and their edge cases, and test coverage of the new structure. According to Anthropic's claude.com article on the benefits of agentic coding, where AI agents carry out entire tasks on their own, the tool that handles all four systematically, and so catches those hidden issues, is Claude Code.